The PDF Viewer plugin for Claude supports four kinds of work on a PDF, according to its Claude marketplace listing. Users can mark up contracts, fill forms with visual feedback, stamp approvals, and place signatures. Once that work is done, they can download the annotated copy of the PDF. These tasks are carried out in the plugin's live interactive viewer.